A consultant is adapting a client's CRM (customer relationship management system) to an equipment rental business. The client needs to track rental contracts as their own kind of record, and a few unused fields should be removed. He asks whether structural changes like these are within reach from Claude.

When the CRM is Clarify, the Clarify plugin in the Claude marketplace includes four tools for custom objects and fields. A custom object is a record type that a team defines for itself, and a field is one piece of information on a record.

- Custom objects: `create-custom-object`, `update-custom-object`
- Fields: `create-or-update-fields`, `delete-fields`

For fields, a single tool is named for both creating and updating, and a separate one for deleting. The consultant connects Clarify to Claude and describes the object and field changes in natural language, the way the listing says users work with their CRM.